**Q: I'm browsing Anthropic's Small Business plugin on GitHub. What's in the "gotchas" file under the contract-review skill?**

It is a reference on edge cases in contract analysis, stored at `small-business/skills/contract-review/reference/gotchas.md` in the anthropics/knowledge-work-plugins repository. Each case is written as a Good/Bad pair, showing a poor way to handle a contract next to a better one. Four cases are covered. The first is flagging standard boilerplate as a red flag. The second is overlooking clauses that are missing from the contract. The third is truncating a large PDF partway through the analysis. The fourth is ignoring whether the contract is a counterparty's template or a negotiated draft. The plugin's README notes that the plugin does not provide legal advice.